The text editor tool reaches every Claude model through the Messages API, giving each the means to view and modify text files. The platforms that offer it are:

- Claude API
- Amazon Bedrock
- Amazon Bedrock (bedrock-runtime)
- Claude Platform on AWS
- Claude Models on Google Cloud (Anthropic managed)
- Claude Models on Google Cloud (Google managed)
- Microsoft Foundry